**`claude rc` gives a trust error in my home folder**

*I'm pretty new to this. I open a terminal, type `claude rc`, and get a workspace-trust error. I haven't changed folders, so I'm in my home directory. How do I get Claude Code to remember that I trust it?*

You can't make it remember there, because workspace trust in the home directory is never saved. Change into a project directory and run the command from that folder:

```
cd my-project
claude rc
```

Claude Code 2.1.214 (July 18, 2026) improved this error message to explain exactly that. In the home directory, the `claude rc` workspace-trust error was reworded to say that trust there is never saved and to suggest running from a project directory.